Someone at a podcast-editing company switched the default key on the Google Cloud Storage bucket registered with Anthropic, and objects were written for a few days before anyone noticed. Attaching a new workspace now fails. The developer wants to undo the change and then disable the stray key.

For customer-owned storage in Enterprise Frontier Safeguards, in beta on Claude Platform, the setup file sets the default key, so reapplying restores it:

1. Apply again from the same folder with the same values.
2. Check that the plan destroys nothing.
3. Send the Admin API attach request again.

Disabling the stray key is the part of the plan to drop. Objects written under the other key stay encrypted with it even after the default is set back, so that key must remain enabled.